Nineteen thinking tokens in one run and 116 in another came from the same prompt, the same setting and the same model, Claude Opus 5.5. Output across those three runs spanned 450–578 tokens. The setting was `high` effort in Anthropic's sweep of Claude API effort levels, and its lowest run fell below the whole 77–97 range of `medium`. Variation of this kind means that a comparison of effort, Claude's token spend per response, should rest on averages across many prompts.